**Release checklist: system prompt v2 for a Claude Fable 5.1 product-review summarizer**

This Claude API application searches reviews with a tool named `search_reviews` and summarizes them in chat. Complete each item before shipping.

- [ ] **The quotation example is complete.** When summarizing, Claude Fable 5.1 repeats source passages without marking them as quotations more often than Claude Fable 5. The system prompt should hold one `<example>` with a `<user>` request, a correct `<response>`, and a `<rationale>` stating why that response is right.
- [ ] **The example models rewording.** Anthropic's sample compares two newspapers in the assistant's own indirect speech and marks a single short phrase, "entirely foreseeable," as a quotation. Ours should likewise reword every claim apart from one short marked phrase.
- [ ] **The tool lines use our tool's name.** The sample response opens with two `[web_search: ...]` lines. Ours should read `[search_reviews: ...]`, so the model understands them as templated tool output and not as literal text to emit.
- [ ] **Old anti-formatting language is gone.** Version 1 banned bullets and bold because earlier models overused them. Claude Fable 5.1 uses less bold and is less inclined toward headers, lists, or quotation marks, so the ban is either removed or rewritten to state when particular formatting is appropriate.
- [ ] **Open sessions keep their original `system` value.** The API's prefix check passes a replayed thinking block only if the system prompt, the tool list, and every earlier message are unchanged. Version 2 becomes the system prompt for new sessions only.
- [ ] **History handling is unchanged.** Assistant turns still go back exactly as returned, including thinking blocks, and no earlier turn is edited between requests.